**Q: When somebody on a Claude Design project gets bumped from viewer to editor, do I have to dig up the original add event to learn their old role?**

Usually the change event itself tells you. The Compliance API activity feed (`GET /v1/compliance/activities`) has a dedicated type, `design_project_member_role_updated` (object `DesignProjectMemberRoleUpdated`), for a change to a project member's role. Its `role` field holds the role after the change, one of "viewer", "commenter", or "editor". Its `previous_role` field holds the role before the change.

For your example, you would see `role` as "editor" and `previous_role` as "viewer". Note that `previous_role` is optional and may be null, so write your handling to tolerate its absence.